**User profiles when you own more than one organization**

User profiles, the `uprof_` records for end customers, are created in a particular organization. Outside Microsoft Foundry, the ID check can fail with `400` `invalid_request_error` when a request and its user profile come from different organizations, and common ownership doesn't change that. One organization on the Claude API and another on Claude Platform on AWS count as two. To use the same user profiles from both, ask your Anthropic account team, which can have one organization share its user profiles with the other.